The triage-nda skill in Anthropic's Legal plugin (repository anthropics/knowledge-work-plugins) tells Claude to look for NDA screening criteria in local settings, for example `legal.local.md`. These criteria form the organization's NDA playbook. According to the skill, the playbook should define five things: mutual vs. unilateral requirements, acceptable term lengths, required carveouts, prohibited provisions, and organization-specific requirements. Loading the playbook is Step 2 of the workflow, coming after the NDA is accepted and before the quick screen.